**`compactionControl` (Claude TypeScript SDK)**

`compactionControl` was the tool runner option that configured client-side compaction (conversation summarizing) in `@anthropic-ai/sdk`:

```typescript
const runner = client.beta.messages.toolRunner({
  // ...
  compactionControl: { enabled: true, contextTokenThreshold: 100_000 }
});
```

The SDK release for Claude API version `2026-10-21` deletes it, together with the `@anthropic-ai/sdk/lib/tools/CompactionControl` module. Since the tool runner's parameters type has no such member, TypeScript flags it as an unknown property. The option was already nonfunctional earlier: in v0.129.0 it stopped working, and supplying it threw an `AnthropicError`.